**Tier 1 of progressive disclosure: the catalog**

The catalog is the first tier of progressive disclosure, the three-tier loading strategy in Agent Skills. It contains the name and description of each skill and is loaded at session start. The cost is about 50-100 tokens per skill. Because the model sees the catalog from the beginning of the session, it knows which skills are available before any full instructions have been loaded.